To look up which granular OAuth scopes go with a given Zoom webinar API endpoint, a developer can consult the Webinars table, filed under Zoom Meeting, in the Zoom plugin's scopes reference. The reference names Zoom's own documentation page, https://developers.zoom.us/docs/integrations/oauth-scopes-granular/, as where its content comes from. It ships with the partner-built Zoom plugin for Claude in the anthropics/knowledge-work-plugins repository on GitHub, and its full path there is `partner-built/zoom-plugin/skills/oauth/references/granular-scopes.md`.